An instructor who teaches acquisition analysis wants a compact example of how a team can write down why it walked away from a deal, so that the reasoning carries over to later targets.

One model is the Keswick Drives memory entry in Deal Desk, a Claude Managed Agents workshop app in Anthropic's cwc-workshops repository. The company is fictitious. The note has three parts: the outcome, a "Why" and a "Lesson".

The outcome describes a variable-frequency drive OEM with $28M in revenue, marked PASSED (2025). The "Why" says that 38% of revenue came from one automotive customer whose contract was up for renewal in 11 months, and management could not explain the renewal probability beyond "we think it's fine." The "Lesson" turns this into a rule: customer concentration above 30% with a near-term renewal means an automatic HOLD until the renewal clears, regardless of the multiple.